Kwame, a research engineer, uses Claude Code in VS Code alongside a few MCP servers. One afternoon a server's task stalls for no visible reason, and he later suspects that it had asked him a question he never saw.

Before Claude Code 2.1.333, a request for input from an MCP server that the panel cannot show was declined silently. That release added a notice for this case, so Kwame now learns that a request was made. Two related notes arrived in VS Code at the same time. A note appears in the conversation when a fallback model answers. Another note appears on the diff tab and on the permission prompt when Claude writes over a file that the editor can't show, so Kwame is told about the overwrite even though he can't view the file there.